# Decision guide: when the On-Call Kit agent seems wrong, noisy or silent

The onboarding guide `ONBOARD.md` in Anthropic's oncall-kit repository gives a remedy for each common complaint about a channel's Claude on-call agent. Find the case that matches.

**The diagnosis was wrong.** Post in the thread, say that it was wrong, and share your findings. The correction gets logged. If the error reveals something missing from a playbook, the agent proposes the fix as a pull request, which a human reviews.

**A standing behavior needs to stop.** Routines are the scheduled jobs that run in the channel, and anyone there can turn one off:

```
@Claude disable the {{routine name}}
```

If you do not know the name, ask for the list:

```
@Claude what routines are set up in this channel?
```

That list is also pinned in the Slack channel canvas under "Standing work in this channel".

**You were paged needlessly, or a page you expected never came.** Open `paging-log.md`, which records the reasoning for every page or no-page decision along with the exact criteria evaluation. Raise the case in the channel. A change to a threshold is made by pull request to `ONCALL.md`, the policy file.

**No status update appeared.** This case concerns channels that run the weather routine, a scheduled status report. It posts only when an event on a fixed list happens, so a quiet channel means "nothing you care about changed" and not "the routine is down". The full report is refreshed every cycle at a link pinned in the channel. If you believe a post should have fired, that is a gate-list bug: raise it, and the gate list is amended by pull request like any other playbook.